An engineering manager is preparing a short note for his team about tools worth trying with Claude Code. For each one he wants some sign of how widely it has been picked up, along with a line on what it does.

For Claude Code Setup, the plugin's marketplace listing on claude.com showed 195,067 installs. He can quote that number as the count that the listing displayed when it was read. The listing also has a "View source" link for the plugin source. For the descriptive line, he can write that Claude Code Setup analyzes codebases and recommends tailored Claude Code automations such as hooks, skills, MCP servers and subagents, and that it does so in read-only mode, without modifying files.